**Connecting with static headers only in an untrusted project**

An MCP server declared in a project `.mcp.json` or at local scope can connect in Claude Code without any of its dynamically generated headers. This occurs while the project folder is untrusted: the header-generating command is skipped and only the fixed `headers` field gets sent. In non-interactive use through `claude -p` or an SDK session, check stderr, where each affected server produces a single line explaining how to grant the trust. That line is the `headersHelper not run` notice, named after the skipped `headersHelper` setting.